Priya manages costing at a plant that makes pump covers. The ERP holds standard costs for the part a customer wants, but no finished job for it has ever been closed out with real numbers. She worries that a quote built on those book figures will look more certain than it is.

For this case, the quote-build skill in the Claude for Manufacturing plugin has a named fallback. When closed-work-order cost is not available, it builds the quote up from standard cost and attaches an exact label: "standard cost (3rd preference, no actual-cost comparable)". The skill gives its reason plainly: standard cost does not say whether the last job made money. With that label on the buildup, Priya and her manager can see that no actual-cost comparable stands behind the price.